**Before I add AdvisorWorld Reference Data to Claude, I'd like to know exactly what I'm getting. How many tools does it come with, and what are they called?**

The plugin provides seven tools, which its Claude marketplace listing names as follows:

- `compare_estate_tax`
- `compare_states`
- `compute_state_tax`
- `dataset_info`
- `estate_dataset_info`
- `get_estate_tax_profile`
- `get_state_tax_profile`

AdvisorWorld Reference Data is a plugin for sourced U.S. state income, estate, and inheritance tax reference data. Its listing says that it can look up and compare that data, estimate state income tax when the required inputs are substantiated, and inspect dataset versions and coverage. Every one of the seven tools is described as read-only and usable without an account or API key.